**Reference card: configuring Anthropic Sandbox Runtime (srt) from a file or from code**

srt works as a CLI tool and as a library. It is an early research preview, so APIs and configuration formats may change.

**Settings location.** The default is `~/.srt-settings.json`. The `--settings` flag selects another path:

```bash
srt --settings /path/to/srt-settings.json <command>
```

**Keys in the README's complete example.**

- `network` holds `allowedDomains`, `deniedDomains`, `allowUnixSockets` and `allowLocalBinding`.
- `filesystem` holds `denyRead`, `allowRead`, `allowWrite` and `denyWrite`.
- `ignoreViolations` maps command patterns, for instance `*`, `git push` or `npm`, to lists of paths.
- `enableWeakerNestedSandbox`, `allowNestedUserNamespaces`, `enableWeakerNetworkIsolation` and `allowAppleEvents` are top-level booleans, and the example sets all four to false.

**A key that depends on the platform.** `network.allowLocalBinding` is a boolean that defaults to false and lets sandboxed commands use local ports directly. Under macOS it permits binding and accepting on any local port plus connecting to `localhost` on any port. Under Windows it permits connections to loopback addresses on any TCP or UDP port and belongs to the machine-wide install. Linux disregards it, since the sandbox's separate network namespace has a loopback that is always usable and is not the host's.

**Library exports.** The package provides two values, the main manager and the store used for violation tracking, along with eight TypeScript types:

```typescript
export { SandboxManager } from '@anthropic-ai/sandbox-runtime'
export { SandboxViolationStore } from '@anthropic-ai/sandbox-runtime'
export type {
  SandboxRuntimeConfig,
  NetworkConfig,
  FilesystemConfig,
  IgnoreViolationsConfig,
  SandboxAskCallback,
  FsReadRestrictionConfig,
  FsWriteRestrictionConfig,
  NetworkRestrictionConfig,
} from '@anthropic-ai/sandbox-runtime'
```